Midway through a dependency upgrade for a grocery-kiosk app, the team issues a new GitHub token. The developer's first idea is to discard the agent's session and create another one with the new value.

Claude Managed Agents allows the token to be rotated on the existing session. The mounted repository is a session resource, so the Go code first looks up its ID and then updates it, using the SDK's beta namespace:

```go
listed, err := client.Beta.Sessions.Resources.List(ctx, session.ID, anthropic.BetaSessionResourceListParams{})
if err != nil {
    panic(err)
}
repoResourceID := listed.Data[0].ID

_, err = client.Beta.Sessions.Resources.Update(ctx, repoResourceID, anthropic.BetaSessionResourceUpdateParams{
    SessionID:          session.ID,
    AuthorizationToken: "ghp_your_new_github_token",
})
```

The session ID changes position between the two calls. `List` takes it positionally, whereas `Update` takes the resource ID positionally and reads the session ID from the `SessionID` field. The new `AuthorizationToken` is a plain string.